**Advanced match options** holds claim conditions, one of two ways to say which identity provider tokens authenticate an app for signing in with Claude (beta). The other way is a **Subject pattern**, which is matched against the token's `sub` claim. Both are on the app's **Client authentication** tab in the Claude Console. Whichever you set, `auth.claude.com` accepts any token from that provider that matches, so write the rules as narrowly as your back end allows.